**Halfway through a long run, Claude Sonnet 5.5 needs to hand the user a code snippet to paste. Can I rely on the progress notes for that?**

Progress-update `thinking` blocks are the wrong channel, because they show the user a summary of the model's note. A snippet has to arrive word for word, and so does a question that the model needs answered.

Give Claude Sonnet 5.5 a tool for sending the user a message, and instruct it to use that tool only for such exact content. Declare the tool in the first request of the session instead of adding it when the need comes up, so the `tools` list (`Tools` in the C# and Go SDKs) doesn't change later.